**40+ websites for structured extraction**

Amazon, LinkedIn, Instagram, TikTok, YouTube, Facebook and Reddit are among the 40+ major websites from which a Claude Code agent can pull structured data through a Claude marketplace plugin. Product details from an Amazon URL and the profile data of an Instagram account are two examples of what a user can request. The plugin that supplies this extraction is Bright Data.